LG CNS's Claude Code migration of a Korean construction company's project management system converted 2,888 of 2,913 APIs, an API mapping completion rate of 99.1%. On the frontend, it moved 1,340 screens from MiPlatform, a proprietary legacy UI platform, to React, across a main portal and a partner portal. The backend and frontend conversions ran at the same time through 24/7 parallel-track operations.